**Q: I only use Claude Code. The Operations plugin with `/status-report` is a Cowork-only thing, so I'm out of luck, right?**

No, you can use it. The Operations plugin from Anthropic's knowledge-work-plugins repository is designed primarily for Cowork, Anthropic's agentic desktop application, but it also works in Claude Code. Installation takes two commands. The first adds the anthropics/knowledge-work-plugins marketplace, and the second installs the Operations plugin from it:

```bash
claude plugin marketplace add anthropics/knowledge-work-plugins
claude plugin install operations@knowledge-work-plugins
```

Run them in that order. The plugin contains `/status-report`, which generates status reports for leadership, along with other commands such as `/vendor-review`, `/process-doc`, `/change-request`, `/capacity-plan` and `/runbook`.